**`server_tool_results.only.tools` under `web_fetch.url_sources`**

`web_fetch.url_sources.server_tool_results.only.tools` lists the tools whose results contribute URLs that may be fetched. It is part of the `anthropic_beta_bedrock_agent` resource in the Anthropic Terraform provider, and the server tools that it can name are "web_search" and "web_fetch". The list takes between 1 and 128 entries, each with a different name. An empty list is rejected, and `none` is the option for allowing no tool's results.

```terraform
url_sources = {
  server_tool_results = {
    only = { tools = [{ name = "web_search" }] }
  }
}
```